REVIEW.md, the review guide for anthropics/anthropic-sdk-java, has two related rules about request handling in the SDK. A client-side copy of validation that the API does is reported as Important. So is code that "validates, reorders, defaults or drops part of a request the caller built". Reviewers report both kinds of code at the same level as functional bugs.